**Which stream events matter if I only display the text?**

*My stream handler for the Claude API keeps the text and thinking content and ignores the rest. Before I add multi-turn support, is there an event I shouldn't be throwing away?*

Keep `signature_delta`. A thinking block has to go back to the API with its whole signature, and a handler that discards this event loses it. The recommended route is to build the message with the SDK's helper, which retains the `signature_delta` event, and to send that assembled message back in the next request. Doing so avoids this 400 `invalid_request_error`, which appears when a signature was cut short, changed, or sent empty:

```text
messages.{i}.content.{j}: Invalid `signature` in `thinking` block
```